**Q: Old habit from test suites: cover everything in one harness. Does that carry over to evals for a Claude-powered application with several features?**

It doesn't. The scoping rule is "one flow, one eval." An application with six flows needs six evals, and a grand unified eval spanning them all is a failure mode to avoid. The rule also limits what you build today. Make the eval for the flow that was asked about, and then stop. If the request concerns your drafting feature, for example, build inputs, a runner and grading for drafting, and leave the other flows for their own evals when they come up.